A shell command can be stopped without any approval prompt in a Claude tab session of Claude Desktop on 3P with Amazon Bedrock, version 19.39161.1 or later, while the session is in **Manual** mode. The user isn't asked, and the command never executes. That is what happens when the command has been flagged by the inference provider's Manual mode review of shell commands.